# Reading one `user` message from an async tools conversation

A Python agent sends requests to the Claude Messages API with `client.messages.create(model="claude-opus-5-6", max_tokens=16000, tools=tools, messages=messages)`. Its `tools` value is a `list[ToolUnionParam]`: a plain `run_tests` definition (`name`, `description`, `input_schema`) and `{"type": "wait_20261101", "name": "wait", "max_wait_seconds": 600}`. `ToolUnionParam` comes from `anthropic.types`, as do `ContentBlock`, `MessageParam` and `ToolResultBlockParam`.

Suppose the tests of `api` (call `id_1`) were started earlier and have just finished. The latest response calls `run_tests` for `web` (`id_2`) and `wait` (`id_3`). Following Anthropic's Python example, the application replies:

```json
{"role": "user", "content": [
  {"type": "tool_result", "tool_use_id": "id_2", "content": "Started the tests of web. They are still running.", "status": "running"},
  {"type": "tool_result", "tool_use_id": "id_3", "content": "A result arrived."},
  {"type": "tool_result", "tool_use_id": "id_1", "content": "Output of the tests of api:\nexpected &lt;Response 200&gt;"}
]}
```

**First block.** `"running"` makes the call async, and the outcome comes later. It was written only after the input passed validation and the work was submitted in the background. Without a usable `package`, the block would be final: "Missing input: package" with `"status": "failed"`. A risky tool would also have verified its approval and values against the application's records first.

**Second block.** The answer to `wait` has no `status`. A late result was collected, hence this text. Had none been collected, it would read "No news. The wait ended after N seconds." while calls run, with N measured by `time.monotonic()`, or "No call is running."

**Third block.** Late final results come after the response's own results. Tool output is untrusted, so it has a label that says where it came from, and `<` and `>` became `&lt;` and `&gt;`. Error messages that quote output get the same treatment. Naming `api` again can help Claude distinguish the two runs.